A business with several stores or brands, or an agency with several clients, may want a separate AI support agent for each one. Claude can set this up by creating agents, cloning one that already exists, updating them, and configuring each agent's actions and widgets. These agent management abilities come from the Chatbase MCP server, the official connector that links Claude to the Chatbase customer support platform.